OAuth is missing from the authentication methods that Claude Platform on AWS currently accepts. On this offering, Anthropic operates the Claude models while AWS supplies the authentication layer, and that layer takes one of two forms: SigV4 request signing or an API key. A client built around OAuth must switch to one of them before it can call the platform. For SigV4, the service name is `aws-external-anthropic`, and the signing region has to match the region in the endpoint URL.